A team building a scheduling application for fitness studios works entirely in C#. They plan to add a Claude Managed Agents agent that rearranges class timetables, and one developer has begun hand-writing request and response classes. Nobody has checked whether Anthropic ships a library for their language.

Anthropic has a C# SDK, and it comes as a NuGet package, so the team can add it to the project as a package dependency. The SDK includes Managed Agents support in beta, and the related types are named `BetaManagedAgents*`: every such name starts with `BetaManagedAgents`.

Before writing any more classes, the developer can search for that prefix in the `anthropics/anthropic-sdk-csharp` repository on GitHub. The repository holds the beta Managed Agents classes and their method signatures.